**Q: Proxy returns 401 since updating Claude Code. We use `ANTHROPIC_AUTH_TOKEN` and a custom `ANTHROPIC_BASE_URL`. What broke?**

Look at the `x-api-key` header first. Claude Code 2.1.353 (December 18, 2026) changed how that header gets set on requests that combine `ANTHROPIC_AUTH_TOKEN` with a custom `ANTHROPIC_BASE_URL`, which is your setup. Since that release, only three things set `x-api-key` on those requests:

- `ANTHROPIC_API_KEY`
- `apiKeyHelper`
- a custom header

`ANTHROPIC_AUTH_TOKEN` is not on that list. If your proxy answers 401, set one of the three so that your requests carry `x-api-key`. The change applies to requests that have both the auth token and the custom base URL.